Completion, error and abort are the states that code awaiting a streamed Claude API response has to account for. A `new Promise()` wrapper built around the stream's `.on()` events is the pattern to avoid in the Anthropic TypeScript SDK, since the stream object already offers a method that covers all three states itself. That method is `finalMessage()`, which resolves to the complete `Anthropic.Message`.

```typescript
// stream comes from client.messages.stream()
// No new Promise() wrapper around stream.on(...)
const result = await stream.finalMessage();
```